**Q: For my `anthropic` Python SDK 1.x upgrade, I plan to add `await` to every raw-response `.parse()` inside an `async def`. Is that a safe rule?**

It isn't, because the enclosing function alone doesn't settle the question. What matters is the client that `.with_raw_response` is accessed on. `AsyncAnthropic` and the other `Async*` platform clients return `AsyncAPIResponse`, whose `parse()` is a coroutine. A sync client returns `APIResponse`, and its `parse()` takes no `await` even when the call sits in an `async def`.

If the client's type is hard to trace, look at the request line. An `await` on the `.with_raw_response...(...)` call, as in `raw = await client.messages.with_raw_response.create(...)`, tells you that the client is async and that the body reads need awaiting.